**Session budgets in Claude Managed Agents**

A session budget is an optional hard ceiling on what one Claude Managed Agents session can spend. Managed Agents is in beta and uses the beta header `managed-agents-2026-04-01`. While the session runs, the platform continuously prices everything it consumes at public list rates. That running total is called the session's list cost, and once it reaches the budget the platform stops issuing new model requests. Deployments take the same budget and apply it to each session that they start.